**Q: I polled an MCP server's events with `cursor: null` expecting the whole history, and got an empty list back. Is the server broken?**

The server is behaving correctly. In MCP Events polling as defined by SEP-3415 (Final, created 2026-10-05), a null `cursor` in an `events/poll` request means "start from now", not "start from the beginning". The server answers with no events and a fresh cursor for later polls. Store that cursor and send it in the next `events/poll` request, then keep replacing it with the one each response returns. The value is opaque: a string such as `"historyId_99842"` is defined by the server, and the client's only job is to keep it and pass it back. The current MCP specification takes precedence over the SEP for any later changes.